**I run many small tasks back to back in one Claude Haiku 5.5 conversation. When should I summarize the history?**

Compact it between tasks, before the prompt passes 100,000 tokens. With Claude Haiku 5.5 on the Messages API, that size is a pricing threshold: past it, every token of the request costs 5 times as much. The multiplier covers the entire request, output included. When tracking prompt size, count cache reads and cache writes too, since both count toward the 100,000. A request with 95,000 tokens read from the cache and 8,000 written to it totals 103,000 and is over the line. Check the total at each task boundary and compact before the next task would cross it.